**Q: How does the corporate-legal closing-checklist skill decide whether an event could trip a MAC condition?**

It starts from the deal's own wording. MAC and MAE stand for material adverse change and material adverse effect, and the closing-checklist skill in Anthropic's corporate-legal plugin (claude-for-legal repository) states that this framing is negotiated in each purchase agreement rather than standard. The skill adds that Delaware, New York and other jurisdictions treat carve-outs and quantitative tests differently. Claude is therefore instructed to pull the defined term from the purchase agreement, then research how the governing law interprets that specific language. Only after that research is it to flag an event as a potential MAC trigger.